For a data-pipeline repair bot, an engineer wrote custom glue: when the cheaper Claude model seems stuck, her code copies the transcript into a separate call to a stronger model and pastes the reply back.

Claude Platform offers this pattern as the advisor strategy, in which a smaller executor model runs the loop and consults a frontier model on demand for plans and corrections. How to turn it on depends on where the agent runs:

- With direct Claude API requests, add the advisor tool to the request. The advisor tool is a beta feature.
- On Claude Managed Agents, give the session an advisor.
- In Claude Code, escalating hard decisions with the advisor tool is supported too.

After switching, she should measure how often the executor consults on her repair tasks, since an advisor helps only when it is asked.